Words from a vulnerability scan report can leave your machine as search terms if you allow Claude to read your connectors while it drafts a threat model. Content found through those connectors can mislead Claude, as can any text that you paste in. Weigh both risks when Claude Code asks what else it may read during the Claude Security plugin's `/claude-security:threat-model` command.